The zoom-apps-sdk skill in the partner-built Zoom plugin, from Anthropic's knowledge-work-plugins repository, lists five environment variables for a Zoom App. `ZOOM_APP_CLIENT_ID` and `ZOOM_APP_CLIENT_SECRET` come from the app's App Credentials in Zoom Marketplace. `ZOOM_APP_REDIRECT_URI` is the OAuth redirect URL, formed from the server URL plus `/auth`. `SESSION_SECRET` is a generated random string used for cookie signing, and `ZOOM_HOST` is the Zoom host URL, `https://zoom.us` or `https://zoomgov.com`.